**Decision guide: adopting tool search on Claude Platform**

The tool search tool lets Claude find tools in a catalog and load them on demand. Four questions settle whether and how to use it.

**Is the catalog large enough to matter?** Tool selection becomes less reliable once Claude has more than 30–50 tools available. Past that size, tool search is a good fit, because it puts only a focused, relevant set in front of the model and so holds accuracy up across thousands of tools.

**Does the model support it?** Claude 4.5 and later models can use either variant, so the model does not force a choice between them.

**Is it offered on your platform?** The feature is stable on all of these:

- Claude API
- Amazon Bedrock
- Claude Platform on AWS
- Claude Models on Google Cloud, in both the Anthropic managed and Google managed forms
- Microsoft Foundry

One condition applies to Amazon Bedrock's bedrock-runtime: tool search works through the InvokeModel API, and the Converse API does not offer it.

**Which search method should Claude use?** With the Regex variant, `tool_search_tool_regex_20251119`, Claude writes regular expression patterns. With the BM25 variant, `tool_search_tool_bm25_20251119`, it phrases the search as a natural language query. Both are server-side tools, meaning that Anthropic runs the search. A team that prefers to run the search in its own application can implement a custom client-side tool search instead.